**Reading which version of a plugin a session has**

To find out the version of each plugin, an application on the Claude Agent SDK for TypeScript can look in two places that release 0.3.214 extended. Both began including the `version` taken from the plugin's manifest. One place is the response to `reload_plugins`, and the other is the set of `plugins` entries in the `system/init` message.